`"tool_use"` is the only `stop_reason` value that keeps the client tool loop of the Claude API running. Any other value ends it, with `"end_turn"`, `"max_tokens"`, `"stop_sequence"` and `"refusal"` as examples. The loop condition reflects this:

```text
while stop_reason == "tool_use"
```

Once the loop exits, Claude has either produced a final answer or stopped for another reason, and the application should handle that second possibility.